# Mentoring conversation: rejected connections from an MCP tunnel client

*A new operator and a senior colleague go over errors in the tunnel client's log of a Claude Enterprise MCP tunnel.*

**New operator:** When Anthropic's side rejects the client, my instinct is to issue another connect token. When is that right?

**Colleague:** It fits `HTTP 401 Unauthorized`. Look up the token's status on the tunnel's page in claude.ai first, then replace the connect token.

**New operator:** What if I find that we stored a setup token, or some other key, in its place?

**Colleague:** That credential is still valid after you swap it out. Find out whether anything else uses it, because revoking cuts those uses off, and then revoke it.

**New operator:** Does a 403 work the same way?

**Colleague:** No. A fresh token does nothing for `HTTP 403 Forbidden`. You check each restriction that the organization uses.

**New operator:** And `HTTP 503 Service Unavailable`?

**Colleague:** Wait for the client to retry. The same goes for `authentication service unavailable`, and a new token helps with neither.

**New operator:** Last week a client logged `invalid credential` after a cleanup.

**Colleague:** Someone had archived the tunnel. Archiving can't be undone, so we created a new tunnel, which you do with the Helm setup or the Docker Compose setup. That message has several causes, so identify yours before acting. One of them is a plan or compliance configuration that rules out tunnels, and for that you contact the Anthropic account team.